# How to Check a Brief Against the `strategic-brief` Command

The `strategic-brief` slash command belongs to the chief of staff agent, a Claude Agent SDK example in Anthropic's claude-cookbooks GitHub repository. The command tells Claude what a strategic brief should contain, so its instructions can serve as a checklist for reading a finished brief.

**Step 1: Count the sections.** Five are prescribed: Executive Summary, Financial Analysis, Talent Perspective, Strategic Recommendation and Alternative Options.

**Step 2: Read the Executive Summary.** It should hold two things, which the command lists as follows:

```markdown
## Executive Summary
- Key recommendation (1-2 sentences)
- Critical metrics impact
```

A key recommendation that runs past two sentences exceeds the requested length.

**Step 3: Check the Talent Perspective.** The command has this section produced via `recruiter`, one of two subagents (helper agents) that Claude is told to coordinate with; the other is `financial-analyst`. Look for the team capabilities required, the hiring implications, retention considerations and the competitive talent landscape.

**Step 4: Check the Strategic Recommendation.** Four elements belong here: a recommended action plan, success metrics, a timeline and milestones, and strategies for mitigating risk.

**Step 5: Count the alternatives.** Alternative Options must offer at least 2 alternative approaches, and each needs its pros and cons. A single alternative falls short of the instruction.

**Step 6: Judge the format.** The command directs Claude to format the brief for board-level presentation. The sections should be clear and the insights data-driven.